**Q: Sample code shows `new Anthropic()` with empty parentheses. Where does it get credentials from? It looks like it would just fail to authenticate.**

With no arguments, the client in the Claude API TypeScript SDK (`@anthropic-ai/sdk`) looks up its credentials in the environment. It can use the `ANTHROPIC_API_KEY` environment variable, or the `ANTHROPIC_AUTH_TOKEN` environment variable, or a profile created by running `ant auth login`.

```typescript
import Anthropic from "@anthropic-ai/sdk";

const client = new Anthropic();
```

Set up one of those three and the empty constructor has what it needs. For local development this is the preferred form, and you should not hardcode a key in your code. The `apiKey` constructor option exists, but it is meant only for cases where you must inject a specific key.